**Do members and Owners see the same usage numbers?**

A member of a Claude Team or Enterprise organization who opens a plugin or skill finds usage figures on that item's own page. An Owner who reaches the item through the **Inventory** tab in **Organization settings** gets identical numbers, shown as **Users (30d)** for distinct people and **Activity (30d)** for times used in the last 30 days. What the **Inventory** tab adds is one view across all of the organization's plugins and skills.